# Zoom User OAuth: acting on behalf of a Zoom user

The partner-built Zoom plugin in Anthropic's knowledge-work-plugins GitHub repository includes a rest-api skill, and that skill's authentication-flows guide describes User OAuth, also called the Authorization Code flow. It is the flow for apps that act on behalf of individual Zoom users.

The flow begins when the user clicks "Connect to Zoom". The app sends the user to Zoom's authorization address:

```
https://zoom.us/oauth/authorize?response_type=code&client_id=XXX&redirect_uri=YYY&state=ZZZ
```

Once the user grants permission, Zoom redirects to the app's callback URL and attaches two parameters, `code` and `state`. The `code` value is the authorization code, which the app trades for tokens. The app then uses the `access_token` for its API calls and refreshes it when it expires.

The trade is a POST to `https://zoom.us/oauth/token`. Its `Authorization: Basic` header carries `CLIENT_ID:CLIENT_SECRET` encoded in base64, and its form-encoded body names the grant type, the code and the callback URL:

```bash
curl -X POST "https://zoom.us/oauth/token" \
  -H "Authorization: Basic $(echo -n 'CLIENT_ID:CLIENT_SECRET' | base64)" \
  -H "Content-Type: application/x-www-form-urlencoded" \
  -d "grant_type=authorization_code&code=AUTH_CODE&redirect_uri=https://yourapp.com/callback"
```

One rule governs the REST API paths that such an app calls. A User OAuth app must put the keyword `me` where a `userId` would otherwise go. A path that names a specific user ID returns "Invalid access token":

```bash
# CORRECT for user OAuth
GET /v2/users/me/meetings

# WRONG for user OAuth — will return "Invalid access token"
GET /v2/users/abc123/meetings
```